The first request your application already sends to the Claude Messages API, with all messages, `system` and `tools`, is nearly enough to get the conversation saved on the server. It lacks two pieces. One is the beta header `message-threads-2026-08-12`, and the other is this field in the request body:

```json
"thread": {"type": "create"}
```

With both in place, the API files the conversation and Claude's answer under the `id` of the response it returns. This is the create step of a message thread, a beta feature whose server copy is short-lived.